# Spend limit lifecycle events in the Claude Compliance API

The Claude Compliance API lists a tenant's compliance activities at `GET /v1/compliance/activities`. Changes to a usage credit spend limit appear in that feed under three activity types, one for each stage of the limit's life:

- `extra_usage_spend_limit_created` when a limit is created
- `extra_usage_spend_limit_updated` when a limit is changed
- `extra_usage_spend_limit_deleted` when a limit is removed

All three define `spend_limit_id`, the tagged ID of the spend limit. The field is optional and nullable, so a reader of the feed has to cope with it being missing or null.

## What the created and updated events describe

The created and updated events carry three optional fields about the limit itself. The `amount` field is the monthly credit limit, expressed in minor units such as cents. On `extra_usage_spend_limit_updated`, `amount` is the new limit. A value of `25000` in cents is 250.00 in the major unit, not 25,000.

The `is_enabled` field is a boolean present in the schema of both events. On the created event it says whether the spend limit is enabled.

The `limit_type` field is a string naming the type of spend limit. Example values are organization, seat_tier, member, service and group. These are examples rather than a closed list, so a parser should accept other strings.

## The `user_id` trap

On `extra_usage_spend_limit_created`, the `user_id` field is deprecated. It holds the tagged ID of the admin who performed the action. It does not identify the member whom the limit targets, even when `limit_type` is member. To look up the target member, use `spend_limit_id`.